**`status: "failed"` versus `is_error: true`: what's the difference?**

I've always flagged tool errors to Claude with `is_error: true`. For an async job that crashed, should I use that, `status: "failed"`, or both to be safe?

On the Messages API they mean the same thing: the call has ended with an error. Pick one, because a `tool_result` block can't have both `status` and `is_error`, whatever their values, and even `is_error: false` counts. As with `is_error: true`, the `content` of a `failed` result has to be text and can't be empty. For an async call (one first answered with `status: "running"`, on Claude Opus 4.8 or a newer model), a later `failed` result ends it with the error. In batch processing, the `status` field isn't allowed.